**I'm writing an MCP client, and one server sent me three icons for the same tool. Is that a bug? Which one do I display?**

It's expected behavior. The Model Context Protocol specification (2026-07-28) lets a server provide multiple icons in the `icons` array so that different display contexts and resolutions are covered. The choice is left to your client, which should pick the icon that best fits its UI requirements. The optional fields on each `Icon` object can guide you when they are present: `sizes` lists dimensions such as `["48x48"]` or `["any"]` for scalable formats, `theme` gives a `light` or `dark` background preference, and `mimeType` hints at the format.